The `/written-consent` skill in the corporate-legal plugin of Anthropic's claude-for-legal repository does not replace outside counsel review for major transactions. It carries a scope warning saying that it is designed for day-to-day consents with direct precedents and that, for major one-off actions such as M&A transactions, outside counsel review is prudent regardless of what the skill produces. The skill states that this warning "is genuine, not boilerplate."